**My logs show `browserState` firing after a call my URL policy rejected, but no state block appears in the result. Why?**

Two separate rules produce that. The browser toolset, in beta in the TypeScript and Python SDKs, calls `browserState` (`_browser_state` in Python) after each call that returns a result, and refused calls and failed calls count. So your driver is asked for its open tabs and recent changes even when the action never succeeded. The `browser_state` block that the SDK builds from this report, however, is attached only to the end of a successful result. An error result carries no block. Make the method safe to run after failures, since any exception from it raises `ToolsetUsageError` and stops the run.